An executive opens the team's metrics screen, sees one large count of active users, and cannot say whether it is good news. Beside it, a daily figure sits next to a monthly one, and she keeps comparing them by mistake.

Two dashboard design principles in the metrics-review skill of Anthropic's product-management plugin cover these faults. Under "Context over numbers", the skill holds that a number without context is meaningless. A dashboard should always show the current value, a comparison (previous period, target, benchmark) and the trend direction. Under "Consistent time periods", it says all metrics on a dashboard should use the same time period, because mixing daily and monthly metrics creates confusion.

She can ask for both changes: a comparison and trend direction beside each value, and a single time period across the whole dashboard.